**Which limit covers playground and Managed Agents usage in the default workspace?**

*Everyone here experiments in the default workspace: playground, Claude Managed Agents, some Claude Desktop. Surely the default workspace's spend limit counts all of it?*

Not necessarily. A spend limit on the default workspace might not count or stop some of the usage in that workspace, and what you describe falls in that group. It includes:

- Usage from the Claude Console, such as playground
- Claude Managed Agents sessions
- Claude Code or Claude Desktop usage, when a member signs in with a Claude Console account and uses the default workspace

The limit that does apply to all of this usage is your organization's spend limit. For a ceiling on these experiments, rely on that one rather than on the default workspace's limit.